**Porting note: a PHP truncation retry does not carry over to C#**

A team is moving a Claude Opus 5.6 reporting job from the PHP SDK to the C# SDK. Both versions use the tool runner, the beta SDK helper that drives the tool-use loop and normally appends each assistant message and its tool results to the conversation history.

The PHP job recovers from replies cut off at the output limit. PHP reads runner state through `getParams()` and changes it through `setMessagesParams()` or `pushMessages()`. Either setter, called in the loop body, cancels the automatic append, and the conversation proceeds from the modified state. The cut-off message is therefore thrown away and the turn is tried again:

```php
foreach ($runner as $message) {
    if ($message->stopReason === BetaStopReason::MAX_TOKENS->value) {
        $current = $runner->getParams()['maxTokens'];
        if ($current >= 8192) {
            break;
        }
        $doubled = min($current * 2, 8192);
        $runner->setMessagesParams(['maxTokens' => $doubled]);
    }
}
```

The key is spelled `maxTokens` because these keys are camelCase, like the named parameters of `toolRunner()`.

C# appears to offer direct equivalents. `SetParams()` and `PushMessages()` mark the state as modified and suppress that turn's auto-append. The difference is in when the loop ends. The C# runner continues only after the stop reasons `tool_use`, `pause_turn`, and `compaction`. Any other stop reason ends the loop, whether or not the state was changed, so a `SetParams()` call made on a `max_tokens` turn produces no retry from that runner.

Two rules apply to the C# port:

1. Change state only on turns whose stop reason is `tool_use`.
2. On such a turn, the runner will not execute the tool calls once state is flagged. The application has to push both the assistant message and a tool result, or the conversation makes no forward progress.